`error.details.error_code` in a Plugins API error (Claude Enterprise organizations) tells apart causes that share one HTTP status but need different handling, such as `plugin_name_taken` and `scan_pending` on `409`. The set of codes is open, and new ones might be added. A client that meets a code it does not recognize should treat the response the way it treats that response's status.